A developer is told what it would cost to run the project's eval against the Claude API as a measurement, and says no. The cost audit carries on anyway. Reading the code and asking for whatever bill amount is visible in the Console yields an approximate cost per task, which is marked clearly as an estimate rather than a measured value. In the `/claude-api cost-optimize` workflow, this labeled estimate replaces the paid baseline run that was declined.